**Q: Someone got onto the VM that runs our self-hosted Agent Proxy for Claude Code. If I replace the Agent Proxy key, are we covered?**

No. Replacing the key and rotating saved credentials is the response to a leak of the Agent Proxy key alone. Once anything beyond the key may be exposed, such as the proxy's other files, its Kubernetes Secrets, or its cloud identity, treat everything the proxy had or saw as exposed.

In that case you replace the proxy itself, in three stages:

1. Cut off the old proxy.
2. Rotate the credentials that the old proxy could read.
3. Set up a new proxy on a new VM or pod.

New runners start only at the end, after the new proxy is set up.